Commit messages from a game studio's repositories flow into a release-notes bot written in Go. Its developer wants Claude to rewrite them for players, using the studio's AWS account, and assumed that Anthropic's own library would be off the table once Amazon Bedrock was involved.

Anthropic's client SDKs do support Bedrock, and the Go SDK has a `bedrock` package for it. One command fetches the package:

```bash
go get github.com/anthropics/anthropic-sdk-go/bedrock
```

The setup for Bedrock's `bedrock-runtime` endpoint also assumes an AWS account with programmatic access and working credentials, which `aws sts get-caller-identity` verifies. Listing the models available on Bedrock, as in Anthropic's example for that task, needs AWS's Bedrock client too, installed with `go get github.com/aws/aws-sdk-go-v2/service/bedrock`. If the bot calls a Claude model numbered 4.6 or lower, the SDK version should be pinned, since those models don't support API version `2026-10-21` on Bedrock.